**We still run `claude-opus-4-6` and `claude-haiku-4-5-20251001`. Must we upgrade before offering Linked billing?**

Neither needs replacing. Linked billing, in beta on the Claude API as part of Claude Platform OAuth, supports both. The supported models are:

- **Opus:** `claude-opus-5-6`, `claude-opus-5-5`, `claude-opus-5`, `claude-opus-4-8`, `claude-opus-4-7`, `claude-opus-4-6`, `claude-opus-4-5-20251101`
- **Sonnet:** `claude-sonnet-5-6`, `claude-sonnet-5-5`, `claude-sonnet-5`, `claude-sonnet-4-6`
- **Haiku:** `claude-haiku-5-5`, `claude-haiku-4-5-20251001`
- **Fable:** `claude-fable-5-2`, `claude-fable-5-1`, `claude-fable-5`
- **Mythos:** `claude-mythos-5-2`, `claude-mythos-5-1`, `claude-mythos-5`, `claude-mythos-preview`

With any of them, a request that sends the `billing_policy` field to choose the payer needs the beta header `user-profiles-billing-2026-10-01`. Endpoints, parameters, and behavior can change during the beta.